A developer adapting an advisor workflow wants to know what comes back when Claude fetches a page that CAISey cited, and why a result might arrive incomplete.

In the Claude for Financial Advisors plugin, that fetch is the CAIS tool `render_citation_page`. It returns the cited pages as images in a list called `pages`. Each entry in the list has two fields: `page_num`, the page's number, and `image_base64`, which holds a JPEG. Size is the complication. According to the plugin, one page has run to about two million characters, more than a client may pass on whole. For that reason the plugin's CAIS rules have Claude put the pages in front of the advisor only if every one came back whole, and report a result that was cut short.